Writing a reusable skill for his shop's pricing work, a small-business developer needs the text to contain a dollar amount such as five dollars, with the currency sign directly before the digit. His colleague maintains a local tool server and wants it to see the same session identifier as everything else when a conversation is picked up again.

Claude Code 2.1.163 covered both needs. For skills, it added the `\$` escape syntax, which includes a literal `$` before a digit in command bodies. He writes:

```
\$5
```

For his colleague, the release made stdio MCP servers receive the same `CLAUDE_CODE_SESSION_ID` as hooks and Bash when a session is started with `--resume`. Her server, the hooks and Bash commands all see one matching value after a resume.